**Q: Sometimes my loop quits early when Claude uses a server-side tool. It finds no calls for my own tools, exits, and the answer is unfinished. Why?**

Look at `stop_reason`. If it is `"pause_turn"`, a server-side tool on the Claude API hit its iteration limit and the turn needs to be continued. A manual Python streaming loop has to handle this before it searches for `tool_use` blocks, or the "nothing to run" exit fires first:

```python
if response.stop_reason == "pause_turn":
    messages.append({"role": "assistant", "content": response.content})
    continue  # send the request again

tool_uses = [b for b in response.content if b.type == "tool_use"]
if response.stop_reason in ("end_turn", "refusal") or not tool_uses:
    break
```

`response` here is the message from `stream.get_final_message()`. Append the paused assistant turn as it is and send the request again. No tool results go with it, because a paused turn has none.